**My MCP server uses a plain API key. I was told Claude's custom connectors are OAuth only, so am I stuck?**

You aren't stuck, because OAuth isn't the only option. When you add a custom connector in Claude, meaning a connection to your own remote MCP server, the setup includes a Request headers setting. It's meant for servers that authenticate with an API key, a bearer token, or another fixed credential instead of OAuth.

Add your API key under Request headers during setup, and Claude sends it on every request to the server. After that, click "Add" and follow the same connection process as for a connector from the Connectors Directory.